# How to prepare a Claude Code plugin for release with the November 2026 tooling

A Claude Code plugin describes itself in `plugin.json`. Two releases, 2.1.323 (November 12, 2026) and 2.1.325 (November 13, 2026), changed how a plugin is checked, installed and presented to users.

**1. State which Claude Code versions the plugin supports.** Version 2.1.323 added the `engines["claude-code"]` field to `plugin.json`. It holds a range of Claude Code versions. A plugin outside its stated range is not installed, not updated and not loaded. Install and update pick the newest version of the plugin that fits.

**2. Validate the TypeScript hooks module.** The same release taught `claude plugin validate` to type-check a plugin's TypeScript hooks module. Every finding is reported as a warning. Add `--strict` when a type finding should make validation fail:

```bash
claude plugin validate --strict
```

**3. Run a test install and count unset options.** Version 2.1.323 added `unsetOptionCount` to the result of `claude plugin install --json`. The number says how many of the plugin's `userConfig` options are not yet set, so it shows how much configuration remains after the install.

**4. Know what your users will read.** Version 2.1.325 reworded three messages: the confirmations for adding a marketplace, the plugin recommendation prompts and the plugin install warning. Each was updated to say that plugins can run code on your computer, with access to your files and shell.

Steps 1 to 3 rely on additions from 2.1.323, so run `claude --version` first to see which version is installed.